**I'm noting down the plugins we use. The Code Review Plugin in claude-plugins-official is by Boris Cherny, correct? And what version does it give?**

Correct. The README of the Code Review Plugin names Boris Cherny as its author and lists the version as 1.0.0. The plugin sits at `plugins/code-review` in Anthropic's claude-plugins-official repository on GitHub, under the `/plugins` folder, which holds internal plugins developed and maintained by Anthropic. It provides the `/code-review` command, which reviews pull requests with multiple specialized agents and uses confidence-based scoring to filter false positives.